**Q: I'm new to this. What gets checked before canva-creator starts building anything, and what happens if I haven't written a brief?**

The canva-creator skill in Anthropic's small-business plugin runs a pre-flight check before Stage 1, the posting calendar. It confirms five items: the brief, your Canva tier, your HubSpot tier, your brand assets and a generation budget, which is an estimate of the campaign's Canva volume. If you haven't referenced or pasted an approved brief, the skill has Claude say: "I'll need the content brief before I can build the campaign. Do you have one from the content-strategy skill, or would you like to write one now?"